**Q: How can I tell that our negotiated discount is in effect on Claude in Microsoft Foundry? Which number should drop?**

Watch the quantity. A negotiated discount shows up as fewer Claude Consumption Units (CCUs) metered, while the price per CCU stays fixed at $0.01 USD. The discount is applied at the token-to-CCU conversion: Anthropic rates your token usage in USD, applies the discount, and converts what remains into CCUs.

Suppose, for illustration, that your usage rates at $300 and your discount is 10 percent. Without the discount you would be metered 30,000 CCU. With it, you owe $270 and are metered 27,000 CCU, each still priced at $0.01 USD. Claude Platform on AWS handles negotiated discounts in exactly the same way.